**Fixing, building, and asking from a GitHub comment**

A developer who finds a bug can comment `@claude fix the TypeError in the user dashboard component` on the issue or PR. One who wants advice can write `@claude how should I implement user authentication for this endpoint?`. To turn an issue into code, the comment might be `@claude implement this feature based on the issue description`. The answer arrives as a comment in that thread and is updated while the work proceeds. All three depend on a workflow running the Claude Code GitHub Action in interactive mode, where it waits for an `@claude` mention.